# Worked example: reading Workspace storage destinations with Terraform

An administrator using the public beta Anthropic Terraform provider (`anthropics/anthropic`) wants to see where each Workspace's retained data goes. The `anthropic_beta_workspaces` data source exposes this through the read-only `inference_data_privacy` attribute, which Terraform reads only when `betas` contains `efs-2026-10-01`.

```hcl
data "anthropic_beta_workspaces" "all" {
  betas = ["efs-2026-10-01"]
}

output "privacy_by_workspace" {
  value = {
    for w in data.anthropic_beta_workspaces.all.items :
    w.id => w.inference_data_privacy
  }
}
```

Each value in the output has three nested attributes: `human_review`, `safeguards_storage` and `transcripts_storage`.

Suppose one Workspace shows `external` under both storage attributes. The data retained by Anthropic's safeguards systems then goes to the External Storage named in `safeguards_storage.external.external_storage_id`. Copies of transcripts and cases (Anthropic's safety findings about those transcripts) go to the External Storage named in `transcripts_storage.external.external_storage_id`.

That read-only string normally starts with `estrg_`. Through Claude Platform on AWS, storage whose `provider_config.type` is `aws` is identified by its bucket ARN instead, in the form `arn:<partition>:s3:::<bucket_name>`. The `<partition>` part is the partition of the bucket's region.

Suppose a second Workspace shows `internal` under both attributes, so neither kind of data uses External Storage. Its safeguards data goes to Anthropic's storage, or to the cloud provider's storage if the Workspace is on that provider's platform. No copies of its transcripts or cases are made. In either Workspace, a recent change may not have taken effect yet.